To read, edit or remove one particular memory in Claude Managed Agents for Amazon Bedrock (beta), a client needs the ID of the memory store and the ID of the memory. The HTTP method selects the action: DELETE for Delete a Memory, POST for Update a Memory, and GET for Retrieve a Memory. All three use this Memory Stores API path:

```
/anthropic/v1/memory_stores/{memory_store_id}/memories/{memory_id}
```